An agronomy advice app answers farmers' questions with Claude Fable 5 (`claude-fable-5`). Now and then a request comes back declined, and the developer has written a wrapper that catches this, swaps in a different model name and sends everything again.

When the decline is a classifier refusal, meaning a classifier refused the request, Claude Platform has a feature for this job. The `fallbacks` parameter lets a request that Claude Fable 5 refused in this way be retried on another Claude model, which is what the wrapper was imitating. Anthropic's "Refusals and fallback" guide covers how to handle classifier refusals and how to use `fallbacks`. Prices, default effort and knowledge cutoffs vary across Claude models, so the developer should compare them with Claude Fable 5's when choosing which model takes the retry.